Data analysis, knowledge retrieval, and experimental design are the purposes served by more than 600 machine learning models, datasets, APIs, and scientific packages that one ecosystem integrates. The same ecosystem makes the interaction between large language models (LLMs) and tools standard. Both claims come from the Claude marketplace listing for ToolUniverse, the name of this ecosystem.